Claude can describe what it is about to do and ask for a tool in one reply, without splitting the two across separate messages. A developer inspecting a Claude API conversation in Python may therefore find a single assistant message with words for the reader alongside a request to run a tool like `set_reminder`. This works because a message can contain several blocks. The explanation sits in a TextBlock, and the tool request sits in a ToolUseBlock.